To try the merchant agent from anthropics/commerce-agents against its mock store and see what a turn produced, a developer can use a terminal console. It shows the agent's reply, the presentation payloads as JSON, the list of tools called and what the turn cost. A single question can be passed with the `--once` flag:

```bash
python merchant-agent/runtime-agent-sdk/main.py --once "how did last week go"
```

Dropping the flag starts an interactive chat instead. The script is `main.py`, the console of the `merchant_agent_sdk` package, which runs the agent on the Claude Agent SDK.